**I added our vendor as a telemetry destination on the Claude apps gateway and assumed it would get everything. Only metrics show up. Is something broken?**

Nothing is broken. Every entry under `telemetry.forward_to` in `gateway.yaml` opts into `metrics`, `logs`, and `traces` separately, and an entry receives only metrics by default.

Think before switching on the other two, because the signals differ in sensitivity. Metrics are aggregate counters such as token counts, cost, and session counts. Logs and traces can carry full Bash commands, tool inputs, and file paths, covering anything Claude Code does on a developer's machine. Set `logs: true` or `traces: true` only on destinations whose access controls and retention policy fit that data. Since the choice is per destination, one collector can take logs while another stays on metrics.